**Q: We moved our support bot from Claude Opus 4.8 to Claude Opus 5 and left the system prompt alone. A newer model shouldn't get pricier on the same prompt, right?**

It can. Anthropic tested this in a support-desk evaluation of 44 tickets with deterministic grading. It used six system prompts, each made by adding to one clean prompt a single pattern common in prompts written for older models. Run unchanged on Claude Opus 5, the prompts written for Claude Opus 4.8 cost 36% more per ticket than they had on Claude Opus 4.8, and accuracy did not change. An unchanged prompt therefore doesn't guarantee an unchanged bill, so audit your system prompt against Claude Opus 5 as part of the migration.